**I filter the Activity Feed on `ccr_agent_proxy_rule_` events to track Claude Tag domain entries. Why do credential changes keep turning up?**

A "proxy rule" covers more than domain entries. It can also be the hosts and paths that get a Bundle credential, so all three events serve both cases:

- `ccr_agent_proxy_rule_created`: a domain entry or a credential is added.
- `ccr_agent_proxy_rule_updated`: a domain entry changes, or a credential's hosts or paths change.
- `ccr_agent_proxy_rule_deleted`: a domain entry or a credential is deleted.

Expect pairs as well. Adding a credential, deleting it, or changing its hosts records a credential event and a rule event for the same change. The Claude Tag API is in beta and open only to Claude Enterprise organizations.